If the information for a task lives in Slack, Notion, or Google Workspace, Claude needs a link to that tool in order to work with the real data. Those three are only a few of the many tools that can be linked. The links are called connectors, and you browse tools and connect them through the Connector Directory.